**Why the query call has brackets and `[0]` in Voyage AI Python code**

A retrieval script embeds many passages and a single question. With Voyage AI's Python client, the lone question still goes into a list as `[query]`, and the script picks the first returned vector with `.embeddings[0]`. The passages are already a list, so all of their vectors are kept.

```python
import voyageai

vo = voyageai.Client()
query = "Who wrote Hamlet?"
documents = ["Shakespeare's works endure in literature.", "Radios are electronic."]

query_embd = vo.embed([query], model="voyage-4", input_type="query").embeddings[0]
doc_embds = vo.embed(documents, model="voyage-4", input_type="document").embeddings
```

The two `voyage-4` calls also label their text by role: `"query"` for the question and `"document"` for the passages. The argument that carries the label is `input_type`.